During the off-season, a farmers' market app switched off its weekly vendor-newsletter job, and in spring someone switched it back on. Now a developer with an up-to-date CLI edits the job's file, and the sync is refused.

From version 2.18.0 of Anthropic's `ant` CLI, `ant apply` refuses a Claude Managed Agents deployment that was paused or unpaused since its last apply. The rule holds even when no person was involved and the server paused the deployment after a failed run. That apply needs `--force`:

```sh
ant apply --force deployments/newsletter.md
```

Before adding the flag, the developer should check that nobody made other changes to the resources, and repeat that check each time the refusal comes up. A coding agent running the command never adds `--force` on its own; it has the user check and waits for their go-ahead.